# Q&A: Approval, output and next steps in the Small Business plugin's content-strategy skill

These questions concern the content-strategy skill in Anthropic's Small Business plugin, published in the GitHub repository anthropics/knowledge-work-plugins. The skill analyzes a business's sales data and produces a prioritized 30-day content brief.

**Once the content-strategy skill has drafted my 30-day plan, does it just send it off to make posts?**

No, there is an approval step first. Step 6 of the content-strategy skill in Anthropic's Small Business plugin is called owner approval and iteration. In it, Claude is told to present the 30-day content brief to the owner and ask three questions: "Does this match your gut?", "Anything to adjust?" and "Ready to feed this to social-content-engine for asset generation?" The last one refers to `social-content-engine`, a separate skill in the plugin that turns a brief into a calendar and posts. The content-strategy skill itself produces strategy only, so the brief reaches asset generation after the owner has approved it.

**Final format after approval?**

Structured JSON. The Small Business plugin's content-strategy skill tells Claude to iterate on the 30-day brief if the owner needs changes, and then, once the owner approves it, to return the final brief as structured JSON that is ready for downstream tools. The order matters: revisions come first, approval second, and the JSON is the approved version. Say a shop owner answers "Anything to adjust?" by asking to move one product out of the "Push hard" group. Claude revises the brief, and the JSON it returns after the owner signs off reflects that change.

**I run an online shop and I'd assumed this content planning skill only reads QuickBooks, PayPal and Square. Is that the whole list?**

It isn't. Beyond those three, the content-strategy skill in Anthropic's Small Business plugin lists two additional data sources, with the mapping kept in the file `reference/v2_sources.md`. The first is Shopify, which supplies per-SKU velocity (how fast each individual item is selling), variant performance, and product images that flow straight into asset generation downstream. The second is Stripe, which supplies subscription and recurring revenue where that is relevant to the business. An online shop would mostly care about the Shopify data, while Stripe matters for a business that bills customers on a recurring basis.

**If I simply ask for a sales brief, my understanding is that Claude produces it right there and doesn't bounce me to another skill. Right?**

That's right. The Small Business plugin's content-strategy skill has a rule for direct invocation: "If the owner asks for a sales brief, run this and return the brief. Don't route them anywhere." Anthropic's plugin contains 44 skills and a router that picks among them from plain-English requests, but a business owner who asks directly for a sales brief is meant to receive one. Claude is told to run the content-strategy workflow and hand back the brief, without redirecting the owner to a different skill or step.

**I'm new to this plugin. How does Claude decide what kind of file my content brief comes in? Will I just get a markdown file?**

You'd get markdown only if that is your stored preference. The content-strategy skill in Anthropic's Small Business plugin tells Claude to deliver the 30-day brief according to the owner's stored output preference and never to default to a markdown file. Claude finds the setting by checking the `Output preference` entry in the `## Business context` block. This rule comes from the plugin's shared style guide, `shared/artifact-style.md`, which the skill references by the relative path `../../shared/artifact-style.md`. The options that the skill handles are a visual artifact (the default), docx, md, notion, canva, and "Best for skill".

**What does the default version of the brief actually look like?**

By default, the Small Business plugin's content-strategy skill renders the 30-day brief as a visual artifact, meaning an HTML page in the plugin's house style. The page leads with what to promote. Each pick comes with the reason behind it, and the supporting numbers are set in tabular-nums, a numeral style in which digits line up evenly. Each push also carries a channel call, the recommendation on which channel to use for it. An owner opening the page therefore sees the promotion picks first, followed by the evidence and the channel for each.

**So I end up with two deliverables, the HTML page and a JSON version, and I'm supposed to review both?**

No, there is one deliverable for you. In the content-strategy skill of Anthropic's Small Business plugin, the visual artifact (the HTML page showing your 30-day brief) is what the owner reads. The structured JSON of the brief rides along with it unchanged, and the skill describes that JSON as "an input to other skills, not a second deliverable." Its job is to carry the approved brief to downstream tools in a form they can consume. Rendering the brief as an HTML page doesn't alter the JSON.

**My team lives in Notion and my designer lives in Canva. Can the brief show up in one of those, and will it clobber something we already have?**

Both are supported. When the owner's output preference is docx, md, notion or canva, the Small Business plugin's content-strategy skill delivers the same brief content in that form. The docx and md preferences produce a DOCX or markdown file. With notion, Claude creates a Notion page through the connector, at a named destination and never overwriting. With canva, Claude creates a Canva Doc through the Canva connector: each run makes a new design, named with the date, and any tables in the brief become lists. Existing work is left alone, since Notion pages are never overwritten and Canva gets a fresh design every time.

**Preference set to Notion, but Notion isn't connected. What happens?**

You still get the brief. The content-strategy skill in Anthropic's Small Business plugin tells Claude to fall back to the visual artifact, the HTML page in the house style, when the owner prefers Notion or Canva output and that connector is not connected. Claude is also told to say that the missing connection is the reason for the switch, so the owner knows why the 30-day brief arrived as an HTML page. The rule applies in the same way to a Canva preference with no Canva connection.

**I set my output preference to "Best for skill." I'm guessing that gives me the HTML page for the content brief rather than a written document?**

Your guess is correct. When the owner's output preference is "Best for skill", the Small Business plugin's content-strategy skill uses the visual artifact, which is the HTML page in the house style. The skill gives its reason in a few words: "this output is a decision page, not prose." The 30-day brief tells an owner what to push, what to hold and which offers to run, so the skill treats a page built around those picks as the best form. "Best for skill" therefore produces the same format as the default.

**Okay, my brief is approved and I'm staring at it. What am I supposed to do with it now?**

The content-strategy skill in Anthropic's Small Business plugin names "make the content" as the natural next step. That runs `social-content-engine`, which turns the brief into the standing calendar and the posts. Two other options sit nearby. "run this brief" uses `canva-creator` for a one-shot campaign build from that exact brief, and "is my marketing working" uses `growth-pulse` to check whether last month's push paid off. Claude is told to offer at most three next steps and to skip any offer that the owner already declined in the session, so something you turned down earlier shouldn't be suggested again.

**We use a sales tool that the skill doesn't mention. I take it Claude will write a custom integration against the vendor's API?**

It won't hand-build one, though your tool can still be used. The Small Business plugin's content-strategy skill calls its named connectors "the tested paths, not a wall." If the owner wants a tool that isn't connected or listed, Claude is told to offer `build-connector`. That skill checks the connector directory first and otherwise connects through Zapier, never hand-building against a raw API. After the connection exists, the tool works in the content-strategy skill like any other optional connector, and it stays under the same approval gates.